# Design note: return types for an admin wrapper over the Anthropic Python SDK

This wrapper covers four areas under `client.organization`: organization rate limits, analytics, compliance settings and the workspaces of a service account. Its type annotations follow what each method returns.

**List results.** Four methods return a `SyncPageCursor`, the SDK's return type for these lists, each with its own item type:

| Method under `client.organization` | GET path | Item type |
|---|---|---|
| `rate_limits.list(**params)` | /v1/organizations/rate_limits | `OrganizationRateLimit` |
| `analytics.summaries.list(**params)` | /v1/organizations/analytics/summaries | `AnalyticsSingleDayActivitySummary` |
| `analytics.users.list(**params)` | /v1/organizations/analytics/users | `AnalyticsUserActivity` |
| `service_accounts.workspaces.list(service_account_id, **params)` | /v1/organizations/service_accounts/{service_account_id}/workspaces | `ServiceAccountWorkspaceMember` |

Only the last of these takes an ID in its path. Its items are memberships of type `ServiceAccountWorkspaceMember` and should not be annotated as `Workspace`.

**Single objects.** Compliance settings need no ID and no list handling. `compliance_settings.retrieve()` accepts no arguments, `compliance_settings.update(**params)` makes changes, and they send GET and POST respectively to /v1/organizations/compliance_settings. One annotation, `OrganizationComplianceSettings`, serves both. Likewise, `service_accounts.workspaces.add(service_account_id, **params)` posts to the same path as the matching `list` and returns a single `ServiceAccountWorkspaceMember`.

**Write operations.** The wrapper exposes no setter for organization rate limits, because `client.organization.rate_limits` consists of `list` alone. An `update` method for rate limits exists at the workspace level, on `client.organization.workspaces.rate_limits`.